The session status `idle`, paired with the stop reason `requires_action`, is how Claude Managed Agents (beta, header `managed-agents-2026-04-01`) shows a custom tool call that never returns on a self-hosted sandbox. The session does not advance past the call; it sits in that state. The same pair of values can also appear, with no error event, shortly after a worker claims a session and fails to mount a memory store, so check whether a custom tool call is actually outstanding.